**Questions and Answers: Nate Parrott and Claude Design**

**Who is Nate Parrott?**
He is a product designer at Anthropic and the person who built Claude Design. In an article dated July 24, 2026, with the product in beta, he explained how he uses it to explore, iterate on and share visual ideas early, ranging from product prototypes to slide decks and animations.

**Why did he start building it?**
He wanted to keep up with engineers. In the fall of 2025 he was the only product designer on Claude Code for VS Code, working alongside two engineers on a friendly interface outside the terminal. The beta shipped at the end of September. Once Opus 4.5 arrived in November, the engineers shipped far more than before while his pace did not change.

**What does he use it for day to day?**
His routine uses include wireframing early ideas and generating 15 versions of a flow to gather colleagues' feedback.

**Which projects has he made with it?**
One is the intro animation shown on signing up for Claude Design. Because he is not an animator, he had Claude Design build a bespoke video editor first and then made the animation in that editor. Others include a subway-times app with adjustable controls for the physics of its motion, and Instagram-style sliders and presets for changing an app's color scheme without putting colors into words. With two teammates he also explored a redesign of the Claude Design editor, which he said would not ship as-is.

**Where does he think design work is heading?**
Parrott argues that better models for building production software shift the work that matters most to earlier stages: coming up with good ideas, aligning everyone and gathering feedback while an idea is still early.